Kwame, who looks after a credit union's core ledger code, sees a green mark on the row about edit protection and tells his colleagues that nothing can change the old files now. A teammate asks whether a helper script could still write to them.

It could. The code-modernization plugin's modernize-preflight command gives the same warning whether Check 7 shows ✅ or ⚠️, so that a green row is not read as a guarantee. A permission deny rule covers Claude's file tools and the shell commands it recognizes, such as `sed`, `tee` and `> file`. It does not cover a script that opens the files itself.

The hard guarantee, the command says, is the operating system: a read-only mount, or a sandbox that blocks shell writes. If Kwame wants `legacy/$system`, the folder holding or linking to the ledger code, truly unchangeable, one of those two is the measure to put in place.